An error on the very first request that asks for a project means the Anthropic Python SDK's `AnthropicGoogleCloud` client could not resolve one. Plain user Application Default Credentials (ADC), an explicit `token_provider`, and credentials without a project all lead there. Resolution succeeds when a `credentials=` object exposes a project (a service account's `project_id`, for instance) or when ADC yields one from a service-account keyfile, instance metadata, or the `GOOGLE_CLOUD_PROJECT` variable. The value matters only if the base URL is derived, and the fix is to set `ANTHROPIC_GOOGLE_CLOUD_PROJECT` or pass the `project` argument.